**Tracking Bundle attachments and shared-channel reply modes in Claude Tag**

To know which Slack channels carry a Claude Tag Bundle, look at where that Bundle is attached, since attach and detach actions alone leave the channel's last-change time untouched. A second gap affects channels shared across an Enterprise Grid's workspaces: a person can switch the reply mode and the time might stay the same. An integration on the beta Claude Tag API (Claude Enterprise only) can miss both events if it watches only the channel's `updated_at` field.